`?event={event_id}` is the deep-link parameter of the Console session viewer for Claude Managed Agents (beta). Fill in an event's ID and the link points to that single event. The viewer itself is the way to inspect a session without writing code. It displays the session's transcript, per-tool statistics, cost and threads.